**Why an Admin API key cannot fetch a federation issuer**

An Admin API key is the wrong credential for reading a federation issuer (an external OIDC identity provider that the organization has registered) by its ID. The credential that works is an OAuth access token, and its scope must be `org:admin`. This rule applies to the Get Federation Issuer operation of the Claude API, called as `GET /v1/organizations/federation_issuers/{federation_issuer_id}`.